Skill and plugin scanning, which checks uploads and edits for malicious content on Claude Enterprise plans, doesn't reach back to older items. Skills and plugins that were already in the organization before scanning was turned on are not scanned. They keep working, so enabling the feature doesn't stop anything that people already use.